An online auction house shows lot descriptions filling in on screen while Claude writes them. Its backend includes a decoder for the chunks that arrive from Amazon Bedrock's InvokeModel API, and the developer wants to know if that decoder survives a move to Claude Platform on AWS.

It doesn't. InvokeModel belongs to the `bedrock-runtime` integration, which streams in AWS EventStream format. Claude Platform on AWS streams with SSE (server-sent events), the same format as the Claude API. The auction house needs to replace its EventStream handling with code that reads SSE, alongside rewriting its request and response shapes to the Messages API format.

A team starting from the other Bedrock integration, `bedrock-mantle`, has no format switch to make. That integration already streams SSE, and the format remains SSE on Claude Platform on AWS.